**Memo to a Team Attending Code with Claude: Reading the Qualifiers**

Many rules in the Code with Claude Code of Conduct depend on a qualifying word or an exception.

Purpose decides some cases. Personal, non-commercial photographs of the conference are allowed, while photography or recording for commercial purposes needs Anthropic's prior written consent. Signs, banners, flags, handouts and materials are prohibited when intended for demonstration or distribution. Bicycles, skateboards, skates and motorized recreational devices are prohibited, but accessibility mobility devices are permitted.

Consent decides others. By attending, each of us consents to being photographed, filmed or recorded by Anthropic or its designated representatives for marketing, promotional and educational purposes. Harassing photography or recording of an attendee without consent is unacceptable, and so is unwelcome physical contact or unwelcome sexual attention of any kind. Sessions designated confidential or no-recording will be clearly marked, and we must comply with those markings.

The wording of the conduct list also matters. It names *deliberate* intimidation, stalking or following, and *sustained* disruption of sessions, workshops or other activities. It covers lewd, sexually explicit or obscene language, gestures or imagery in public spaces, and offensive comments, spoken or written, about the personal characteristics that the Code lists, such as age, race or career stage. Clothing or behavior that is provocative, offensive or unsuitable for a professional environment is unacceptable, and clothing or items displaying offensive language or images are prohibited.

Several items are prohibited with no stated exception: adhesives such as glue; handcuffs, zip ties, chains and other restraint-type items; megaphones, portable speakers, horns, whistles and other noise-making devices; drones or unmanned aircraft; and inflatable items such as balloons or beach balls.